**`$.clock.every`, `$.clock.after` and `$.clock.now`**

`$.clock.every` and `$.clock.after` are the timer methods of the Claude Code mods API, standing in for `setInterval` and `setTimeout` respectively. Both take the delay in milliseconds as the first argument and the function second. Both return a timer object that has a `cancel()` method. A third method, `$.clock.now()`, is awaited and yields the time in milliseconds.

```javascript
const timer = $.clock.after(5000, fn) // calls fn once, five seconds from now
timer.cancel()
const now = await $.clock.now()
```